**Q: I'm new to Zoom development. Can I manage the apps themselves through an API, like seeing which ones exist, making a new one or removing one?**

The Zoom Marketplace API covers all of those tasks. The Zoom plugin's reference in Anthropic's knowledge-work-plugins repository lists four operations on two paths, each with an operation ID, which is the operation's name in Zoom's OpenAPI document:

- `GET /marketplace/apps` lists apps (`ListApps`).
- `POST /marketplace/apps` creates apps (`CreateApps`).
- `GET /marketplace/apps/{appId}` gets information about an app (`getAppInfo`).
- `DELETE /marketplace/apps/{appId}` deletes an app (`deleteApp`).

The paths sit under the base URL `https://api.zoom.us/v2`. Check each operation's Zoom API Hub page for the exact scopes before you implement it.